To keep a prototype simple, Amara, a backend developer at a travel startup, wrote a launch script that starts the session worker on the same machine and stays open until the worker finishes. Her colleagues report that Claude's work gets cut off mid-task.

The script is a `spawn-runner` hook in a Claude Code self-hosted environment (public beta on Team and Enterprise plans), run by the orchestrator to start runners on demand. A hook that starts `claude self-hosted-runner` on the orchestrator's host and waits for it, in the foreground or with `wait`, is still running when `--hook-timeout` ends, 60 seconds by default. The orchestrator then stops the hook and the processes under it, including that runner and the session's Claude process, so a turn still in progress is cut off. Amara's hook should submit the runner to her platform and exit 0.